**Worked example: sorting an error log from a limited sandbox**

A team using Claude Managed Agents (beta, header `managed-agents-2026-04-01`) runs a script in a `limited` cloud sandbox. The script calls the Claude API with a valid key, and its log records the status and part of each message:

```
A 400 cannot be redeemed from a sandbox with restricted network access; retry without it
B 400 Requests sent from a sandbox with restricted network access are not allowed to validate a credential.
C 403 Requests sent from a sandbox with restricted network access are not allowed to use this endpoint.
D 403 Access restricted by network policy. Contact IT Administrator.
E 404 (file download)
```

Line A is a Messages API request redeeming a fallback credit. The team can move it out of the sandbox or resend it without the credit. Claude Code and the Claude Agent SDK would have done that resend automatically. Had the request used best-effort mode, this 400 would not have been returned, and a retry with no appended assistant message would run at the normal price.

Line B came from validating an `mcp_oauth` vault credential.

In line C the status matters. With 403, the call was creating or updating a vault or vault credential. With 400, the same text would mark another restricted call, distinct from the types in A and B.

Line D is the general 403 for restricted calls outside the vault and memory messages. B, C and D all move out of the sandbox.

Line E names no cause and resembles a missing file. The team checks which organization owns the key, and moves the download out if it is another organization.